**For our audit report, can I count every `approved` increase request as an explicit admin approval?**

*We pull Claude Enterprise members' requests for higher limits via the Spend Limits API.*

No, that would overcount. The `approved` status means the request was resolved with approval, and three different events produce it:

1. An admin approved the request explicitly.
2. Another admin action raised the member's spend limit.
3. Anthropic support raised a spend limit on your organization's behalf.

Label the column "resolved with approval" or similar. One caution for your own automation: setting a limit directly with `POST /v1/organizations/spend_limits` does not transition a pending request, so call the approve endpoint when you intend to resolve one. `approved` is terminal, and such requests have a `null` `spend_summary`.